Eight operations belong to SMS Consent, the largest of six tags (operation groups), and one belongs to Phone Plan, the smallest. Between them come Phone Numbers with 6, Cloud Peering Provider Exchange with 5, and Setting and SMS Campaigns with 4 each. Together they make 28 endpoint operations over 17 path templates, the coverage that the Zoom plugin for Claude reports for the Zoom Number Management API.